A code reviewer sees a teammate's call that turns text into vectors with only a list of strings passed in. He wants to know which model that call ends up using and which other settings were left at their defaults.

The Claude Cookbooks embeddings guide gives the specification of the embedding method in Voyage AI's `voyageai` Python package:

```
voyageai.Client.embed(texts : List[str], model : str = "voyage-2", input_type : Optional[str] = None, truncation : Optional[bool] = None)
```

Only `texts`, a list of strings such as `["I like cats", "I also like dogs"]`, has no default. The `model` argument names the embedding model and defaults to `"voyage-2"`; the guide's recommended options are `voyage-2` and `voyage-code-2`. Both `input_type` and `truncation` are optional and default to `None`. The teammate's call therefore runs on `voyage-2` with no input type and no truncation setting specified.